Teams auditing their code for aging Claude API model IDs in June 2026 had a two-month window for one of them. A notice on June 5, 2026 deprecated the model, put its Claude API retirement on August 5, 2026, and advised moving to Claude Opus 4.8. The string to search for was `claude-opus-4-1-20250805`, which identifies Claude Opus 4.1.